**The `userPrompts` category**

`userPrompts` is a category of `otlpContentCapture`, the key that adds content to the OpenTelemetry export of Claude Desktop on third-party (3P). It captures user message text, conversation titles and the names of users' projects. By default it also captures model responses, even if `assistantResponses` isn't listed, and those responses include the messages that Claude sends in the middle of a task. A prompt from the Claude tab can additionally carry the user's time zone and local time, unless the **Location metadata** switch is off.